**List Session Thread Events on Amazon Bedrock**

List Session Thread Events is a beta endpoint of Claude Managed Agents on Amazon Bedrock. It returns the events of a single thread, and that thread belongs to a session. The call is an HTTP GET, and both the session and the thread are named in the path:

```
GET /anthropic/v1/sessions/{session_id}/threads/{thread_id}/events
```

The path begins with `/anthropic/v1/`, passes through `sessions` and `threads`, and ends in `events`.